The file `plugins/plugin-dev/commands/create-plugin.md` defines the `/plugin-dev:create-plugin` command of the plugin-dev toolkit for Claude Code. Its frontmatter, the metadata block at the top of the file, declares an optional plugin description as the argument and lists nine allowed tools:

```yaml
argument-hint: Optional plugin description
allowed-tools:
  [
    "Read",
    "Write",
    "Grep",
    "Glob",
    "Bash",
    "TodoWrite",
    "AskUserQuestion",
    "Skill",
    "Task",
  ]
```

The body of the command reads whatever description the user supplied through the `$ARGUMENTS` placeholder, which it labels as the initial request.